The Stewdio plugin for Claude, which is used to create motion graphics, brand assets and animations, provides 18 tools. In alphabetical order they are `capture`, `create_assets`, `create_comment`, `create_file`, `delete_asset`, `delete_file`, `edit_xml`, `list_assets`, `list_comment_threads`, `list_files`, `open_stewdio`, `read_documentation`, `read_xml`, `rename_asset`, `rename_file`, `resolve_comment_thread`, `send_feedback` and `write_xml`.